**Q: I added the advisor tool to my Claude API request. Does my thinking config now control the advisor as well?**

No. When the advisor tool is in the request's `tools` list, the `thinking` setting applies to the executor only, which is the model that uses the tool. It doesn't carry over to the advisor.

Suppose the request contains this alongside the advisor tool:

```json
"thinking": {"type": "adaptive", "display": "summarized"}
```

The `"adaptive"` type lets the executor determine whether and how much to think, and `"summarized"` puts summary text in its thinking blocks. Treat that field as the executor's configuration, and don't edit it expecting to configure the advisor's thinking.